Whether an `mcp_tool` hook's call gets stopped in Claude Desktop on 3P depends on the server and the session. Calls to an SSH host's server, or to a plugin server that Claude Code runs, go through under every permission value. For a server the app serves itself (most servers in the org-plugins folder, for example), `blocked` halts the call. A missing entry or `ask` can halt it in SSH sessions, yet on no plugin server in local sessions. Halting a hook does not prevent the action it guards from running. These values are set as `permission` in `orgPluginSettings`.